**If a Claude thread is wiped within an hour, what's its retention classification?**
*I read that message threads are short-lived and memory-only. I'd guess that puts them in the zero data retention column.*

That guess is wrong: message threads are not eligible for zero data retention (ZDR). A message thread is the beta Messages API feature that keeps a conversation on the server so that later turns send only new messages. What you read about its lifetime is accurate. The API holds the contents in memory, never writes them to durable storage, and deletes them no more than 1 hour after the thread's last use. Those handling terms and the ZDR status are separate facts, and the status is "Not eligible". Your use of other ZDR eligible features is unaffected.